Filtering fetched pages with code reduces token consumption, but it changes zero data retention (ZDR) eligibility. Claude Platform calls this behavior dynamic filtering, and it is why web fetch tool versions from `web_fetch_20260209` onward fall outside Legacy ZDR and EFS ZDR by default. That range takes in `web_fetch_20260309` and `web_fetch_20260318`. To run one of them with dynamic filtering turned off, put `allowed_callers` on the tool entry in the Messages API `tools` list, shown here in Python:

```python
tools=[
    {
        "type": "web_fetch_20260318",
        "name": "web_fetch",
        "allowed_callers": ["direct"],
    },
]
```